One way to render a single list of live captions in the Zoom Video SDK for Web is to hold final and interim text separately and join them on every update. Interim text sits in a Map under the key `${userId}-${source}`, where `source` is 'caption' or 'translation', and a newer interim result replaces the older one. A message with `done` true removes the key and joins the final list. The update callback gets finals first, then interims. This is the design of `TranscriptionManager`, the example class in the transcription guide of the Zoom plugin for Claude.

```javascript
getAllTranscriptions() {
  // Combine final transcriptions with current interim results
  const interim = Array.from(this.interimMap.values());
  return [...this.transcriptions, ...interim];
}
```